Anthropic's SDK toolsets for browser use and computer use are two beta classes, shipped in the Python and TypeScript SDKs, for building agents on Claude. The browser toolset produces an agent that works inside a web browser, and the computer toolset produces one that works on a desktop. Because such an agent operates the browser or desktop itself, it can use applications that offer no programmatic interface. A supported model such as `claude-opus-5-6` can run the agent.